# Feasibility chat: can Claude produce our client deliverables?

A consulting firm's partner asked an engineer whether Agent Skills in the Claude API could take on the firm's paperwork.

**"What are these Skills?"** The pre-built ones are Anthropic's additions to Claude's capabilities: specialized expertise for creating documents, analyzing data, processing files and similar tasks.

**"We make decks, models, reports and PDFs. Is each covered?"** There is one pre-built Skill per format, and the verbs differ:

- `pptx` creates and edits PowerPoint presentations.
- `docx` creates and edits Word documents.
- `xlsx` creates and analyzes Excel spreadsheets.
- `pdf` generates PDF documents.

Revising last quarter's deck falls under `pptx`, and examining a workbook falls under `xlsx`. The listed job of `pdf` is generation.

**"And our own valuation method?"** That is domain-specific expertise, which belongs in a custom Skill. The Agent Skills Cookbook shows examples of how to build one.

**"How would we confirm what's on offer?"** The Skills API lists Skills and returns the name and description of each. Claude loads that same metadata at startup to work out which Skills are available.

**"What does a trial cost us in effort?"** The Agent Skills API quickstart is meant to take under 10 minutes. It begins by listing Skills, then builds a PowerPoint presentation by enabling Skills, sending a request and accessing the generated file. The prerequisites are a Claude Console account from platform.claude.com, basic familiarity with API requests, and either a client SDK or just `curl` and `jq`.